**Q: Claude Managed Agents session: send the message first, or start listening first?**

Listen first. Open `events.stream()` on the session, and only then call `events.send()`. The stream delivers only events emitted after it opens, so the reverse order can miss the start of the turn: anything emitted between the send and the opening of the stream never reaches that listener. The Chat SDK × Claude Managed Agents quickstart (`managed-agents/chat-sdk` in anthropics/claude-quickstarts) follows this order in `src/managed-agents.ts`, and its `skill.md` names the rule "Stream first, then send".